**Briefing: Bigdata.com for an Investment Team Using Claude**

*What it is.* Bigdata.com brings market information to AI and is listed in the Claude marketplace (claude.com/marketplace/plugins/bigdata). Its coverage runs across stock research, market data, sentiment, fundamentals, earnings call transcripts, SEC filings and financial news.

*What it claims about its answers.* The listing states that every answer comes with citations and that each claim can be traced to a real source.

*Who it serves.* It is built for portfolio managers, analysts and investors. The tasks that the listing names are due diligence, competitor tracking, pre-FOMC briefings, earnings previews and recaps, and stock research. FOMC stands for the Federal Open Market Committee.

*What a team can do with it.* Team members can pull tearsheets, which are summary sheets on one subject, for a company, an ETF, a country or a market. They can check the earnings calendar and screen names by sector or by metric. An analyst writing an earnings recap might use a company tearsheet, while a portfolio manager preparing a pre-FOMC briefing might turn to the country and market ones.

*How it handles competitors.* The listing says that users can follow competitors through three channels, namely news, filings and sentiment, and can do so "while the signal is still forming."

*What it takes to start.* On getting connected, the listing's own words are "Connects in seconds, no setup."